To save space, an intern at a board-game publisher added a cleanup task that wipes remembered record IDs after one week. Soon the security channel began repeating sign-offs from ten days earlier as if they were new.

The repeats come from the daily re-read of Security posture activities in the Compliance API Activity Feed. That run looks back 15 days, so any `id` forgotten too early appears unseen and gets stored again.

The retention rule has two parts. Record the start time of each daily re-read that completes; a run that fails partway is not recorded. Then delete a stored `id` only if it was stored more than 16 days before the latest recorded start. The cutoff is measured from that recorded start and not from the current time, so if daily re-reads stop completing, the cutoff stays where it is and the IDs remain available for deduplication.